**Q: Claude made me a nice LaTeX chapter from my notes, but it's a bit plain. Do I have to start over to get something richer?**

No, continue the same conversation with a follow-up prompt. Claude can add design elements beyond the basics, including margin notes, visual hierarchies and call-out boxes, and it applies design thinking to make the content more functional and engaging. A request like this one works:

```
Add margin notes with key insights, a visual table of contents at the chapter start, and use different shading for 'Quick Check' boxes where students can test understanding before moving forward.
```

The "Quick Check" boxes in that prompt are spots where students test themselves before continuing, and they get different shading.